Priya, a build engineer, has just cloned a repository on a laptop that also holds credentials for production dashboards. She hesitates before opening Claude in it, worried that something will start poking at her systems on its own.

The repository is Anthropic's On-Call Kit (anthropics/oncall-kit on GitHub), and it has no install-time triggers, by design. The first time Claude opens a session in a fresh clone, one with no `STACK.md` yet, it introduces itself, lays out the five setup phases and offers to start. `STACK.md` is the file that setup generates later to map capabilities to the team's connected tools.

Nothing runs, probes or connects until Priya gives an explicit yes. She also doesn't have to memorize the installation steps beforehand, because Claude presents the phases itself when that first session opens.